Even after adding the Claude Code folder to his User PATH on Windows, front-end developer Jonas still gets "not recognized" in a fresh terminal panel inside his code editor. Two causes are worth checking.

First, a terminal inside an editor takes its PATH (the directories searched for programs) from the editor itself. Opening another panel doesn't help, so he should quit and reopen the editor. This applies to both PowerShell and CMD.

Second, the change may never have been saved. In PowerShell he prints the stored value and looks for `.local\bin`:

```powershell
[Environment]::GetEnvironmentVariable('PATH', 'User')
```

If `.local\bin` is missing, he runs the two PATH commands again:

```powershell
$currentPath = [Environment]::GetEnvironmentVariable('PATH', 'User')
[Environment]::SetEnvironmentVariable('PATH', ("$currentPath;$env:USERPROFILE\.local\bin" -replace ';+', ';').TrimStart(';'), 'User')
```

Then he restarts the terminal and runs `claude --version`.